An importer of ceramics in Melbourne shares her business summary with a partner in London. A figure marked only with a dollar sign would leave him asking which dollars it means.

The output template of the business-pulse skill in Anthropic's Small Business plugin removes that question. It tells Claude to write each amount with the business's ISO currency code, such as `AUD`, `GBP` or `USD`, followed by the figure. The code comes from the `## Business context` block and fills the template's `{{CCY}}` placeholder. The instruction is direct: "Never emit a bare `$`," and the formatting rules extend this to any bare symbol.

Large figures are shortened. Thousands are written like `AUD 43k` and millions like `GBP 1.2m`, with no unnecessary decimals. Her amounts therefore appear with `AUD` in front of them.